**`agent.custom_tool_use` and its result event**

`agent.custom_tool_use` is the Claude Managed Agents (beta) event that carries a custom tool's name, input and `evaluated_permission` outcome. For an allowed call, run the tool in your system and send `user.custom_tool_result`, putting the event's ID in `custom_tool_use_id` (Java `customToolUseId`, PHP `customToolUseID`, C# and Go `CustomToolUseID`). In this Python example, `event` is the tool call and `call_tool` is your own function:

```python
client.beta.sessions.events.send(
    session.id,
    events=[
        {
            "type": "user.custom_tool_result",
            "custom_tool_use_id": event.id,
            "content": [{"type": "text", "text": call_tool(event.name, event.input)}],
        },
    ],
)
```